New objects under `slab/` or `safeguards-data/slab/` are the signal that a customer-owned Amazon S3 bucket still works with Enterprise Frontier Safeguards (EFS), a beta feature. Watch those locations while you send requests, because doing so is how you notice a failure. The Admin API fields `healthy` (the outcome of the latest check) and `last_checked_at` (the time of that check) can't replace this. When Anthropic's daily check reaches no result, both fields keep their old values, and a broken bucket can go on reporting `healthy` as `true`.